**I'm comparing `result.result.error.type` to `"invalid_request_error"` for failed Claude batch items. Am I on the right path?**

You're one level short. For an `"errored"` result from the Message Batches API, the TypeScript SDK nests the API error two `error` levels deep, at `result.result.error.error`. Assign that to a variable and check its `type`. In this snippet, `result` is one item from `client.messages.batches.results(id)`:

```typescript
if (result.result.type === "errored") {
  const apiError = result.result.error.error;
  if (apiError.type === "invalid_request_error") {
    console.log(`[${result.custom_id}] Validation error - fix and retry`);
  } else {
    console.log(`[${result.custom_id}] Server error - safe to retry`);
  }
}
```

A match on `"invalid_request_error"` marks a validation error, where the request itself needs fixing. Other error types are handled as server errors.